A very simple calculator app was the first thing Anthropic growth marketer Austin Lau built with Claude Code. He asked for it just to see how Claude would respond. As he recalled, Claude created the back end and "a little simplistic front end," and then told him how to run it. Anthropic's January 2026 article says this small experiment changed his perspective on what he could achieve across his work tasks.